**`BetaServiceAccount` is a pure identity (Claude API, beta)**

A Claude API service account, returned by the beta organization endpoints as a `BetaServiceAccount` object, is a pure identity: a name plus an organization. Authorization lives on whatever references the account, which means the workload identity federation rules that target it. Calling `POST /v1/organizations/service_accounts` therefore establishes who the workload is. The account also carries an org-level role in `organization_role`, either `developer` (the default) or `admin`.